On joining a privacy team, a junior associate sees a clean weekly report and asks whether that also means no change in the law has left the company's policy out of date. The report does not answer that question. It came from `policy-monitor`, a skill in the privacy-legal plugin of Anthropic's claude-for-legal repository, which watches internal practice drift: cases where what the team actually does moves ahead while the privacy policy stays behind, such as an approved new data category that the policy never mentions. It does not catch regulatory changes. External legal changes are the job of a different skill, `reg-gap-analysis`. To learn whether the team's own conduct still matches the policy, the associate uses `policy-monitor`; for a question about changed regulations, she turns to `reg-gap-analysis`.